**Q: What does a good Okta-to-Anthropic token exchange look like versus a bad one?**

A successful Workload Identity Federation (WIF) exchange, in which your Okta JWT is traded for Claude API access, returns two things to look for: an `access_token` that begins with `sk-ant-oat01-`, and `expires_in`, a value in seconds. A failed one can come back as an opaque `401` of type `authentication_error` whose message is just `Authentication failed`. If you see that response, look up the deny reason on the Claude Console's authentication history page at `https://platform.claude.com/keys/workload-identity?tab=history`.